The `/claude-api hillclimb` flow, which tunes a Claude-powered app against a fixed eval, sets a rule about where per-case results come from: a case's transcript and its score must both derive from the same model call. The runner should save the transcript of the very response that gets graded. Calling the model a second time just to collect a transcript is a mistake, because the stored text and the grade then belong to different samples.